**When I run `/ide` in Claude Code from a separate terminal window, it installs an extension into my open editor. Can I turn that off for good?**

Yes. The global config key `autoInstallIdeExtension` decides whether `/ide` installs the Claude Code IDE extension in a running VS Code, Cursor, or Devin Desktop when you run the command from an external terminal. It is a Boolean that defaults to `true`, which explains what you saw. Set it to `false` in `~/.claude.json` and `/ide` won't install the extension:

```json
{
  "autoInstallIdeExtension": false
}
```

Use that exact file, because Claude Code ignores this key in `settings.json`.